**Paid Claude plans and directory submission**

A paid Claude plan lets a person submit to Claude's directory through the developer portal at claude.ai/directory/manage. Any paid plan qualifies. The directory has plan, role and organization requirements for who can submit, and those requirements are the same whether the submission is a connector (a remote MCP server that provides tools and data to Claude) or a plugin.